A contractor receives a cost-estimate workbook from a client, in the client's own font and with some cells shaded differently from the rest. He wants his prices entered without breaking anything. For edits to an existing file, Anthropic's xlsx skill (in the anthropics/skills repository) tells Claude to match the file's conventions exactly, and says those conventions override every guideline in the skill. So the skill's own preference for Arial or Times New Roman gives way to the client's font. The first step is to find the designated input cells, the ones meant for typing in, which a distinct font color, fill or shading marks. Claude is to write only there and to leave every existing formula untouched.